# Timeline of a Step 3 run in the clinical-trial-protocol skill

The clinical-trial-protocol skill in Anthropic's anthropics/healthcare repository builds a study protocol in steps that pass work along through files in a `waypoints/` folder. Step 3, the "Clinical Protocol Intervention Details" subskill, produces Sections 6-7. Its instructions to Claude run in this order.

**First, verification.** Claude reads `waypoints/02_protocol_metadata.json` to see that `step_2_status` is "completed" and confirms that `waypoints/02_protocol_foundation.md` exists. An unfinished Step 2 ends the run here: Claude displays an error beginning "Error: Step 2 must be completed before Step 3." and exits.

**Second, reading.** With Step 2 confirmed, Claude reads the protocol template and the shared guidance. Two quality principles apply from this point: comprehensive over brief, and specific over generic.

**Third, synthesis.** Claude writes the two sections for the particular intervention and indication. Three bodies of data feed the text. The intervention metadata supplies type, name, classification and regulatory status. The Step 1 clinical research summary supplies similar trials, dosing information and safety profiles. The existing protocol draft supplies study design, endpoints and the schedule of activities. Structure and regulatory requirements come from the template selected in Step 2. The resulting content deals with how the intervention is administered, prepared and handled, with dose modifications if applicable, with randomization and blinding, with compliance monitoring, and with discontinuation procedures.

**Fourth, output.** Sections 6-7 are saved in `waypoints/03_protocol_intervention.md`, a new file rather than an addition to the Step 2 file.

**Last, tracking.** Claude updates the protocol metadata tracking file.